**I stripped our Claude pre-warm request down to just the model and system prompt. Production calls set an effort level, and they keep missing the cache. Connected?**

Quite possibly. The thinking configuration and `output_config.effort` are rendered into the prompt, so they affect which cache entry a request matches. A pre-warm request (`max_tokens: 0`, used on the Claude API to fill the prompt cache before real traffic) with a different configuration can write an entry that your real requests never hit.

Give the pre-warm call the same thinking configuration and the same `output_config.effort` as the follow-ups. One limit applies: a `max_tokens: 0` request that sets extended thinking (`thinking.type: "enabled"`) is rejected with an `invalid_request_error`.